A chart PNG under 50 KB may be low resolution, because 300 DPI output should exceed that size. Anthropic's initiating-coverage skill (equity-research plugin, financial-services repository) uses this threshold as a spot check on the first 5 chart files only, collecting undersized ones in `small_files`. Verification can still pass when the warning appears, since the verdict ignores file size. The check lives in `verify_charts()`, run in Step 6 of Task 4, and reports like this:

```python
if small_files:
    print(f"   ⚠ WARNING: {len(small_files)} files may be low resolution")
else:
    print(f"   ✓ All sampled files have adequate size")
```